By the time a customer support lead logs on, dozens of unread emails and busy team channels are waiting, and sorting them eats her first hour. Austin Lau, growth marketing lead at Anthropic, described his answer to the same overload in a June 3, 2026 article: a "daily briefing" task in Claude Cowork that runs every morning at 6am. Claude Cowork is connected to his Slack and Gmail, and his prompt tells it to review unread emails and the channels he cares about, sort them into buckets, and produce a short report. That report gives him a TLDR of what to look into, flagged emails grouped by type, channel summaries, and any overnight product-related incidents that could have impacted marketing. Lau says anyone drowning in Slack and email can run some version of it.